A release manager's team has its own conventions for commits and pull requests, and she'd like Claude Code to stop carrying its default guidance on that workflow. Claude Code 2.1.69 gave her two ways to take it out. One is a setting, `includeGitInstructions`. The other is an environment variable, `CLAUDE_CODE_DISABLE_GIT_INSTRUCTIONS`. Both were added for the same purpose: removing the built-in commit and PR workflow instructions from Claude's system prompt, the standing instructions Claude receives from Claude Code. She can choose the setting if she manages Claude Code through its settings, or the environment variable if she configures it from the shell environment where it is launched.